**Q: Can I get Explore or Plan in Claude Code to start up with my skills already loaded?**

No. Explore and Plan are built-in agents, and Claude Code's built-in agents don't preload skills. Preloading is available only to custom subagents, the ones you define yourself with an agent markdown file in `.claude/agents`. In that file's frontmatter, the `skills` field names the skills to load at startup:

```yaml
skills: accessibility-audit, performance-check
```

So if a delegated task needs specific skills in place from the beginning, create a custom subagent for it, or add this field to a custom agent file you already have.